**Q: My understanding is that `legal-builder-hub` checks a community skill once when you install it, and after that updates come through unchecked. Correct?**

That's mistaken. The `legal-builder-hub` plugin in Anthropic's Claude for Legal runs a security review on every install, made up of a hidden-content scan, injection detection and a structural trust check, and it also re-scans at update. The Claude for Legal README says that, with this re-scan, "a skill that was clean at v1.0 and poisoned at v1.1 gets caught." The plugin also keeps an install log, an auditable record of what is installed, where it came from, under what license, and with what review verdict.